To see whether a Claude model supports one particular effort level, such as `xhigh`, look at that level's own flag in the model's record. The example response from `GET /v1/models/{model_id}` (Get a Model, in the Claude Models API) lists `max`, `xhigh`, `high`, `medium` and `low` individually, next to a general `supported` flag. They are found in the `effort` object under `capabilities`, so the flag for `xhigh` is at this path:

```
capabilities.effort.xhigh.supported
```